**I put "Opus 5.5" in `deniedModels` and it's still in the picker**

*I copied the name exactly as it appears in Claude Desktop on third-party (3P). Shouldn't that work?*

It won't. `Opus 5.5` is the display name the picker shows, and it turns off no Claude model. In `deniedModels`, text that isn't a family name (such as `opus`) or a Claude model ID is matched literally, so it turns off only a model whose ID is exactly that text. That literal match is how you would block a gateway routing alias. For Claude Opus 5.5, use its ID:

```json
{
  "deniedModels": ["claude-opus-5-5"]
}
```